A before-and-after view of personal preference changes works well in an orchestra's admin panel, except for guest musicians. Their older rows show blanks on both sides, a browser called `UNKNOWN`, and an address of all zeros.

These are placeholders from the Compliance API Activity Feed on Claude Platform. They appear on account-level activities (those belonging to a member's account rather than to one organization) that were recorded for a member on a domain the parent organization has not verified. The `ip_address` is `0.0.0.0` and the `user_agent` is `UNKNOWN`. In `claude_user_settings_updated`, each `previous_value` and `current_value` is `null`.

The panel can label such rows "details unavailable". Verifying the guests' domain restores most of these details, not necessarily all. If the parent organization requires SSO, a newly verified domain requires it too, for the same products.